# How to Start Building on the Zoom Chatbot API

These steps follow the API Selection Guide in the team-chat skill of the partner-built Zoom plugin (anthropics/knowledge-work-plugins repository). The Chatbot API lets an application send Zoom Team Chat messages as a bot.

**1. Pick the right app type.** Chatbots require a General App (OAuth). Server-to-Server (S2S) OAuth does not work for this, because S2S apps don't support the Chatbot feature, according to the guide.

**2. Get credentials.** Environment setup is the first of the guide's next steps, and for a chatbot the credentials include the Bot JID.

**3. Request a token.** No user has to log in, since the Chatbot API uses the client_credentials flow. Send the request to `https://zoom.us/oauth/token`, the URL the guide specifies for token exchange:

```javascript
const credentials = Buffer.from(`${CLIENT_ID}:${CLIENT_SECRET}`).toString('base64');
const response = await fetch('https://zoom.us/oauth/token', {
  method: 'POST',
  headers: { 'Authorization': `Basic ${credentials}` },
  body: 'grant_type=client_credentials'
});

const { access_token } = await response.json();
```

The other OAuth URL, `https://zoom.us/oauth/authorize`, is reserved for the user consent step and plays no part in this request. The returned `access_token` is used as a bearer token for `https://api.zoom.us/v2/im/chat/messages`.

**4. Build a first bot.** The guide calls this step Chatbot Setup.

**5. Learn the webhook events.** Webhook Architecture is the last step listed for chatbots. Webhooks are how a bot handles user interactions such as slash commands and button clicks.

A developer who picked the Team Chat API, which posts as an authenticated user, follows a different sequence in the guide: get credentials, implement the OAuth flow, and then send a first message.